A property-management assistant chats with tenants through long repair disputes. Whenever a ticket changes status, the backend regenerates the system prompt and reorders the tool list, and the savings from prompt caching vanish on that turn.

Prompt caching in the Claude Messages API reuses a stored prefix of the prompt, in the order `tools`, `system`, `messages`, and a hit needs an identical match. A change at one level invalidates that level and everything after it.

The fix is to keep the tools and the top-level system prompt exactly as first sent, then deliver each change by appending a mid-conversation system message, an entry in `messages` with `{"role": "system"}`. The cached prefix still matches because nothing before the new message was touched. This works only on models that support mid-conversation system messages; Claude Sonnet 5 does not.